Months after a conference ended, the developer of an event-planning tool notices that the full record of an agent's venue-booking work is still available. He had expected it to disappear after the job was done, and wonders whether something is broken.

Nothing is. The tool is built on Claude Managed Agents, where sessions (`/v1/sessions`) are stateful resources. A session's transcript persists until you delete it, so removing old transcripts is a step that he has to add to his own post-event routine.

A second condition matters if the organization's settings change. Under Enterprise Frontier Safeguards zero data retention (EFS ZDR, in beta), or with Anthropic Human Review turned off, Anthropic's Managed Agents service runs sessions only in some workspaces. Managed Agents is not HIPAA eligible, and it is ZDR eligible only when self-hosted under Legacy ZDR.